**Q: What kinds of government services does Anthropic have in mind when it talks about Claude Mythos 5.2 for public sector defense?**

In announcing Claude Mythos 5.2 in AWS GovCloud (US) on November 30, 2026, Anthropic said that agencies must protect the services they provide from being disrupted by cyber attacks. It named critical services that support benefit payments, emergency response and public health as examples. The role Anthropic describes for Claude is helping teams know where they are vulnerable and what to fix first. Verified U.S. public sector security teams reach Mythos 5.2, along with Claude Opus 5.5 and Claude Sonnet 5.5, through Amazon Bedrock.